A maintainer needs to switch an older notebook to a different Claude model and finds the same string typed into many separate cells. The cookbook-audit style guide in the anthropics/claude-cookbooks repository shows a setup that avoids this hunt: the model name is defined as a constant. Its good example gives the reason in a comment:

```python
# constant model name is easier to change 
MODEL = "claude-haiku-4-5"

client = anthropic.Anthropic()
```

The guide's setup template uses the same pattern with another model, `MODEL = "claude-sonnet-5-5"`. In both places the constant is defined in the setup code, after the environment variables are loaded with dotenv and before the client is created. The maintainer adds a `MODEL` line to her setup cell and replaces the scattered strings with the constant.